The error-recovery rule in the Claude Code Migration Kit's RULEBOOK.md template separates two kinds of return that often share one sentinel in the source language, such as NULL, None or -1. Allocation-failure returns and structural-error returns must not share one target construct. An allocation failure aborts the operation. A structural error records the error and returns whatever partial result the original code returned. Every guard row in the inventory, templated in `templates/inventory.tsv`, records its kind as `allocation-guard` or `precondition-guard`.